**Can I fetch Files API outputs after I've rolled back?**

*Our agents produced outputs through the Files API on self-hosted Claude Managed Agents 0.20.0. I was going to redeploy the older release first and grab the files afterward.*

Reverse that order, because the old release can't serve those outputs. With 0.20.0 still running:

1. Stop handing new work to agents.
2. Let the sessions finish.
3. Download the outputs that you need.
4. Have your clients stop sending the `self-hosted-files-2026-12-09` beta.

The last step matters on its own account: the old release can refuse that beta, so clients should no longer send it by the time the earlier version is serving them.